**Q: We're shipping a paid app and want to include a font under the SIL Open Font License 1.1. I believe that's fine as long as the license travels with it. Correct?**

Correct, and the copyright notice has to travel with it too. Condition 2 of the license, as reproduced in THIRD_PARTY_NOTICES.md of the anthropics/skills repository, allows original or modified versions of the font files to be bundled, redistributed and/or sold with any software, provided each copy contains the copyright notice and the license. Three forms of inclusion are accepted: stand-alone text files, human-readable headers, or the appropriate machine-readable metadata fields within text or binary files. Metadata fields qualify only as long as the user can easily view them.